The worked example of the cash-flow-snapshot skill, in Anthropic's Small Business plugin, shows that a slightly positive 30-day net can coexist with a shortfall risk as large as the whole payroll. In its sample data, the 0–30 day window has an expected net of +USD 600. Payroll of USD 22,000 hits April 15, however, while the two receivables do not clear until April 28–29, so the flagged shortfall risk is up to USD 22,000.